**Q: What is "Couldn't open Claude Desktop" telling me, and does Claude Code quit when it happens?**

It means the system command that Claude Code uses to open Claude Desktop failed. The failed command is shown in parentheses, as in this macOS example:

```text
Error: Couldn't open Claude Desktop (`open` exited 1: LSOpenURLsWithRole() failed for the URL claude://resume?session=<session-id> with error -10814). Open Claude Desktop and try again.
```

What follows depends on how you asked. After `/desktop` or its alias `/app` inside a session, the session remains in the terminal. With `claude --desktop` in your shell, the message is printed without the `Error:` prefix and the command exits with status 1.